On-demand use of Amazon Bedrock from Claude Desktop on 3P (third-party inference) needs no tier setting at all. An administrator who wants the `priority` or `flex` tier instead has the app send that value in the `X-Amzn-Bedrock-Service-Tier` header. Those are the only two accepted values. The setting that controls this header, supported since Claude Desktop version 1.5186.0, is the enum key `inferenceBedrockServiceTier`.